Oskar maintains a large set of repositories and has timed jobs for all of them, many set for the same hour. One night more than a hundred come due together, and some start late instead of on time.

Oskar's jobs are Claude Code cloud scheduled tasks (research preview) that use a schedule trigger, which runs a task on a recurring cadence or once at a specific future time. Scheduled runs, including one-off runs, are limited to 100 per hour, counted for his account. A run over that limit isn't dropped; it waits until the limit resets.

This hourly limit is separate from subscription usage and has no overage, so turning on usage credits doesn't raise it. Oskar can spread his start times across several hours with `/schedule update` in the CLI or at claude.ai/code/routines.